A university's Claude Enterprise Owner, Lena, wants only the library staff to try the merged way of chatting and running tasks at first, with other departments joining month by month.

The order of steps matters. When an Owner or Primary Owner turns on Chat and Cowork unified (the unified Claude experience) in Organization settings > Capabilities, everyone on a built-in role gets it. So Lena first moves the other members to a custom role with it turned off, in Organization settings > Roles, keeps the library staff on a role that has it on, and then enables it. To add departments in waves, she can sync role membership through SCIM, the provisioning link with her identity provider.

Mobile is an exception: admins can't yet limit access there to selected roles, but they can block mobile access through their identity provider.